A predefined role for Claude Models on Google Cloud (Anthropic managed) is a bundle of Google Cloud IAM permissions, and three exist: `roles/claude.viewer`, `roles/claude.user`, and `roles/claude.admin`. You grant the role on the Google Cloud project. The check happens elsewhere: the permissions inside the role are evaluated on a workspace or on the Anthropic organization.